**Why SSH fails even to an allowed host**

If Claude, working on a Slack channel task, tries to open an SSH session or connect to a database over its native wire protocol through the proxy, allowing the host will not make it work. The obstacle is the protocol, not the destination. In Claude Tag such traffic would have to cross Agent Proxy, the boundary around Claude's sandbox, and nothing other than HTTP and HTTPS passes through it.